**Compacting a long Claude Code conversation feels quicker than it used to. Am I imagining that?**

You're probably noticing a real change. Compaction is the step where Claude Code writes a summary of the conversation, and version 2.1.341 (December 9, 2026) made it faster. The release changed `/compact`, auto-compact and `/rewind` to write the summary directly, with no draft first. Because all three were covered, the speedup applies whether you run `/compact` yourself, let auto-compact do it, or get a summary through `/rewind`. Running `claude --version` shows whether you have 2.1.341 or newer.